A production supervisor opens the plant's list of open corrective actions, hoping to read what a defect cost and the details of the case against the vendor. He finds two identifiers, a single sentence and a flag, and assumes something failed to load.

Nothing is missing. When the `root-cause-capa` skill in Anthropic's Claude for Manufacturing plugin updates a Quality Register row, its rule is that "the row carries references, never content." The NCR (nonconformance report) and the 8D (the eight-discipline corrective action report) appear as their identifiers and a one-line summary.

Claude is told to put nothing from the internal 8D's cost data into the register, and nothing from the redacted customer pack. The supplier signal stays on the Supply Chain page. The register carries only the supplier-caused flag, which marks purchased material as the leading candidate cause.